**Q: Opus, Sonnet, Fable, Haiku... I'm setting up a few different agents and honestly can't tell what each one is meant for. Can someone give me the short version?**

Create Agent (`POST /v1/agents`), in the Claude API's Managed Agents beta, gives each model a short characterization. `claude-opus-5-6` offers powerful intelligence for coding, knowledge work and long-running agents. `claude-sonnet-5-6` is an efficient model for coding and agents. `claude-fable-5-2` is built for the most ambitious work in coding, enterprise workflows and the sciences. `claude-haiku-5-5` is the fastest model for high-volume, real-time tasks.

By those descriptions, an agent handling many quick real-time requests matches `claude-haiku-5-5`, and a long-running knowledge-work agent matches `claude-opus-5-6`. The choice goes in each agent's `model` parameter.